**Q: One of my background sessions hung halfway through a response. Do I need to delete it and dispatch the task again?**

Open the session first. In Claude Code v2.1.200, opening a background session that had stopped responding made the supervisor restart its process, and the session continued the interrupted response from where it left off.

The supervisor is the part of Claude Code that stops, starts, and restarts background session processes. Your sessions are listed in agent view, the research-preview screen you reach with `claude agents`, where attaching to a row enters the full conversation. This recovery behavior needs v2.1.200 or later.